A recipe-app team keeps one Claude link for its staging ingredient database and another for production. During a rebuild, production received the staging secret, and its log now says `invalid credential`. One teammate proposes deleting the staging secret at once to tidy up.

Each link is an MCP tunnel in Claude Enterprise, and the tunnel client logs `invalid credential` when its connect token belongs to another tunnel. The fix is to replace the connect token on the production install with one for the production tunnel.

The teammate's cleanup needs a check first. The old token is listed on the other tunnel's page, here the staging tunnel's page in claude.ai. It should be revoked only if no install on that tunnel uses it. Since staging still runs on that token, the team leaves it in place.